**Q: What do I actually get with Claude Opus 4.8? I'm on Opus 4.7 now and don't want to lose any tools by switching.**

You keep them. Claude Opus 4.8, launched May 28, 2026 with the model ID `claude-opus-4-8`, has the same set of tools and platform features as Claude Opus 4.7. That covers task budgets, the advisor tool, computer use, and high-resolution image input of up to 2,576 pixels on the long edge.

For capacity, Claude Opus 4.8 supports a 1M token context window by default on four platforms: the Claude API, Amazon Bedrock, Google Cloud, and Microsoft Foundry. Its maximum output is 128k tokens.